Before extracting metrics for an earnings update, Claude must hold two sets of numbers: full financial results from the actual release, including revenue, earnings per share (EPS) and margins, and consensus estimates from before the earnings, with their source date. It must also have done four things: searched for "latest earnings", read the real press release, opened the call transcript and verified its date, and confirmed the quarter is the most recent one. These six conditions form part of the mandatory verification before Step 3 in the earnings-analysis skill, from Anthropic's financial-services GitHub repository.